A paralegal has sat through intake forms where "just one question" hid five separate requests and ran off the bottom of the screen. The cold-start-interview skill in Anthropic's corporate-legal plugin (claude-for-legal repository) sets a batch-size rule aimed at that problem. Its limit of 2-3 questions per turn means 2-3 answerable prompts, counting subparts, so one question with 5 subparts counts as 5 questions and is over the limit. The test given to Claude is whether the user can answer without scrolling: if the questions do not fit on one screen, there are too many. Where possible, the skill prefers structured tap-through questions, because they require neither scrolling nor typing. When he runs `/corporate-legal:cold-start-interview`, each turn is meant to be small enough to answer in one view.